**Shortest possible Claude Tag entry to block a host?**

*Don't want to fill in ports, methods and paths if I can skip them.*

Skip them. A block entry added with nothing but `hosts` already has the widest reach, because the block defaults for the three omitted `match` fields are every port, every method and every path:

```json
{
  "match": {"hosts": ["tracker.example.com"]},
  "action": {"type": "block"}
}
```

Adding `ports`, `methods` or `path_patterns` as lists narrows what the entry matches, so include them only when a partial block is what you want. These defaults apply when you add the entry to a Bundle. The Claude Tag API is in beta and limited to Claude Enterprise organizations.